Two parts of an application need rewriting when its advisor, the model consulted mid-turn for guidance, moves from the Messages API to a Claude Managed Agents (beta) agent. The request side loses three options, because `max_uses`, `max_tokens` and `caching` have no field there; only `type` and `model` are available. The response side stops parsing `advisor_tool_result` blocks and reads thread events instead. The starting point of that migration is the `advisor_20260301` server tool, and the destination is this member of `multiagent`:

```json
"advisor": {"type": "enabled", "model": "claude-opus-5-6"}
```